**How do I stop Claude Code from running things I haven't approved?**

Claude Code is designed to work within limits that you set. Anthropic names three mechanisms for this: permission modes, allow and deny rules, and hooks. Together they decide what runs with your approval and what runs without it, so the boundary is yours to configure. There is also auto mode, in which safeguards check higher-risk actions before they run and block the ones they flag as risky. Anthropic cautions that auto mode relies on classification systems and does not eliminate risk.